**Sign-in passes. What else to check before announcing the server?**

*Rolling out an internal docs MCP server through an MCP tunnel in Claude Enterprise. OAuth is done and claude.ai lists the connector as connected for me.*

Test the tunnel with a tool call. The connected status appears after you sign in to the authorization server and approve access, so it verifies the OAuth sign-in. Checking the MCP server's tools is an additional step, and a tool call through the MCP tunnel is the way to do it. That makes two checks for your rollout. First, connect the connector from your own connector settings in claude.ai, on a device that can reach the authorization endpoint. Second, run a tool call against the tunneled server.